**Content moderation in digital applications, and Claude's role in it**

Content moderation is a critical part of keeping a digital application safe, respectful and productive. Claude, a large language model (LLM) from Anthropic, can be used to moderate the user-generated content inside such an application, for example the comments posted on a social media platform. In this role Claude is an alternative to a traditional machine learning (ML) approach or a rules-based approach.